**Shift+Tab in Claude Code**

Shift+Tab is the key combination that cycles between modes in Claude Code. Pressing it once enters acceptEdits mode. Pressing it a second time cycles into plan mode, the mode used to have Claude lay out how it would approach a task before changes are made. Anyone who wants plan mode needs both presses, because stopping after the first leaves the session in acceptEdits.